The cheaper a model's cache reads are relative to its input price, the steeper the penalty for rewriting a prefix in Claude prompt caching. Reads at 0.1x input make a 5-minute cache write 12.5 times a read at list prices, which is the case on Claude Haiku 5.5. Reads at 0.05x make it 25 times, as on Claude Sonnet 5.5 and Claude Opus 5.5. Reads at 0.025x make it 50 times, which applies to Claude Fable 5.1, Claude Fable 5.2, Claude Mythos 5.1, and Claude Mythos 5.2.